**Q: My wrapper around the Claude Messages API has a try/except for failures and nothing else. A reviewer says I'm missing a check on successful calls. What check?**

The reviewer most likely means `stop_reason`. Errors tell you that the API failed to process your request. A request that succeeds still has to end somehow, and every successful Messages API response carries a `stop_reason` field saying why Claude stopped generating. Your try/except never sees that information, because nothing went wrong at the request level.

Read the field before you hand the output onward. Depending on its value, your code has four kinds of next step: use the response as it stands, continue the conversation, retry, or fall back to another model. For instance, `end_turn` means a natural finish, while `max_tokens` means the output reached your limit.